`Marketplace name cannot contain control or bidirectional-formatting characters` is an error from `claude plugin validate` in Claude Code, and `Plugin name cannot contain control or bidirectional-formatting characters` is its counterpart for a plugin's `name`. Removing the offending character, for example an escape or a newline, resolves either one. Before v2.1.247, a marketplace name with these characters was reported only as `Marketplace name impersonates an official Anthropic/Claude marketplace`.